**Q: I'm sketching the fraud architecture from Anthropic's financial services agent guide. I have DynamoDB kicking off Claude's review of risky payments and Lambda holding the scores. Did I get that right?**

Those two roles are swapped. In the real-time fraud monitoring architecture described in Anthropic's financial services guide to building autonomous AI agents, AWS Lambda is the trigger: it invokes Claude's analysis on high-risk transactions. Amazon DynamoDB is the component that maintains the real-time fraud scores.

The guide says this arrangement enables instant decisions that balance security with customer experience. Both services sit alongside Bedrock's streaming inference and Amazon Kinesis Data Streams, which the same design combines to analyze transaction patterns, merchant profiles and customer behavior.